The breakdown-diagnosis skill in Anthropic's Claude for Manufacturing plugin lists "a new asset with no history" among its edge cases. When the failed machine has no maintenance history to search, the skill tells Claude to fall back to the manufacturer's manual and to sibling assets, meaning other machines of the same model. Claude is also required to state which of these it used.